Five kinds of work make up Anthropic's account of how teams pay down technical debt faster. Teams analyze legacy systems, transform them systematically, automate testing and validation, make security and compliance updates, and generate documentation. Anthropic names Claude Code as the tool used in each case, listing all five on its code modernization solution page under the heading "Using Claude Code for code modernization."